**`Organization.Webhooks.Get`, `.Update` and `.Delete` (Anthropic Go SDK, beta)**

`Get`, `Update` and `Delete` on `client.Beta.Organization.Webhooks` each act on one organization webhook endpoint at /v1/organizations/webhooks/{webhook_endpoint_id}. In the Anthropic Go SDK, these beta methods use GET to read the endpoint, POST to change it and DELETE to remove it. Each takes a context, a `webhookEndpointID` string and its own params struct. `Delete` returns `*anthropic.BetaDeletedOrganizationWebhookEndpoint`.

```go
client.Beta.Organization.Webhooks.Get(ctx context.Context, webhookEndpointID string, query anthropic.BetaOrganizationWebhookGetParams) (*anthropic.BetaOrganizationWebhookEndpoint, error)
client.Beta.Organization.Webhooks.Update(ctx context.Context, webhookEndpointID string, params anthropic.BetaOrganizationWebhookUpdateParams) (*anthropic.BetaOrganizationWebhookEndpoint, error)
client.Beta.Organization.Webhooks.Delete(ctx context.Context, webhookEndpointID string, body anthropic.BetaOrganizationWebhookDeleteParams) (*anthropic.BetaDeletedOrganizationWebhookEndpoint, error)
```